The endpoint a TypeScript application calls decides which Anthropic package it needs. Calling the Claude API directly at api.anthropic.com means using `@anthropic-ai/sdk`. Going through the `:rawPredict` publisher-model API calls for `@anthropic-ai/vertex-sdk`. Reaching the first-party Claude API served through Google Cloud, known as Claude Models on Google Cloud (Anthropic managed), is the job of `@anthropic-ai/google-cloud-sdk`.